Most requests to an eyewear shop's order agent are routine exchanges and address changes, yet Claude Opus 5 generates a lot of output for them. The owner refuses to switch models. The lever left is effort, a per-request setting on the Claude API that trades cost against intelligence: try `low` on the same model.

In Anthropic's September 6, 2026, search on tau2-bench retail, with prompt caching on, moving Claude Opus 5 from default effort to `low` cut cost per task from $0.142 to $0.119 USD, or 17%. On 57 held-out tasks the pass rate didn't drop: 76.0% before, 77.2% on the two deciding runs, and 77.8% on a later three-run confirmation. Output tokens fell 34% while the number of calls stayed flat.

Test it on your own tasks. From Claude Sonnet 5's default effort, `low` scored 77.2% against 79.5% on the same benchmark and wasn't kept.